**Q: I'd love to give users a blurred background or their own picture behind them. I can just call the method for everyone, can't I?**

No, check first: some devices don't support virtual backgrounds, and the Zoom plugin's web reference (anthropics/knowledge-work-plugins) says to always test with `stream.isSupportVirtualBackground()`. In the Zoom Video SDK for Web, one method, `stream.updateVirtualBackgroundImage()`, covers all three cases. Pass `'blur'` to blur, an image URL for a custom background, or `undefined` to remove the effect.

```javascript
const stream = client.getMediaStream();

if (stream.isSupportVirtualBackground()) {
  await stream.updateVirtualBackgroundImage('blur');
  await stream.updateVirtualBackgroundImage('https://example.com/bg.jpg');
  await stream.updateVirtualBackgroundImage(undefined);
} else {
  console.log('Virtual backgrounds not supported on this device');
}
```